**What 50 report extractions cost on three Claude models**

Pulling three fields from each of 50 project reports cost $0.0380 in total on Claude Haiku 4.5, which completed 42 tasks at $0.0009 apiece. Claude Sonnet 5 finished all 50 for $0.0984, or $0.0020 per completed task, and Claude Opus 5 finished all 50 for $0.2323, or $0.0046 per completed task. Newer models will give different results. These numbers came from Claude Academy's August 2026 demo eval, built around the fictional consultancy Meridian.